Losing the cache for forty turns of history can result from changing one sentence. Imagine a coding assistant on the Claude API that swaps a line of its operator prompt when the user enters review mode. If the line lives ahead of the conversation, everything after it stops matching the cached prefix, and all forty turns are re-processed uncached. The place that has this effect is the top-level `system` field, which renders before `messages`. Leaving it byte-identical from request to request is what keeps the earlier turns readable from the prompt cache.